Empty working folders greet the staff of a cycling-route guidebook publisher the morning after a rollback. Their agent, on self-hosted Claude Managed Agents with Docker Compose, now runs 0.16.x, and an editor is ready to ask it to rebuild every elevation table from scratch.

Rebuilding isn't necessary. Releases 0.16.x and earlier don't mount session volumes, the on-disk storage that holds a session's files. Earlier files are therefore missing from `/workspace`, but the volumes remain on disk, and the tables can be copied from them. This recovery is possible only on Docker Compose.

New work needs care as well: files created on these releases last only until the sandbox stops. Before upgrading again, the team should copy the volumes of any sessions that were archived, deleted, or lost in a restore, because the upgrade deletes those volumes even with idle cleanup off.